**We're on Enterprise and turned off Claude Sonnet 5 org-wide since none of our Claude Tag channels use it. Now routines can't call external APIs, though a few actions still go through. Coincidence?**

It isn't. Channel sessions and routines run in auto mode, and the permission checker that reviews each action runs on Claude Sonnet 5 whichever model the sessions use. On the Enterprise plan, an admin can turn a model off for the whole organization, and while Claude Sonnet 5 is off, the checker blocks actions it would otherwise allow. External API calls in channel threads and routine runs are a typical example. Actions named by an auto mode allow rule still run, which would explain the ones that go through.